The release of Sonnet 3.5 was the moment one software creation platform picked Anthropic's Claude for its agent. That platform was Replit, which made the choice in 2024 and has kept Claude as its underlying model through several generations of Anthropic models. The claim that "Anthropic has had the best coding models on the market" since that release comes from Replit's President and Head of AI, Michele Catasta, quoted in Anthropic's case study.